In TypeScript, feeding the tool runner, `client.beta.messages.toolRunner()`, with tools from a Model Context Protocol (MCP) client you manage means passing the tool list and the client to `mcpTools(tools, mcpClient)`. To send a server's prompt to Claude, convert its messages with `mcpMessages(messages)`. A resource that belongs in a message goes through `mcpResourceToContent(resource)`, and one you plan to upload as a file goes through `mcpResourceToFile(resource)`. These Anthropic SDK functions are the client-side MCP helpers, and they need both packages from this command:

```bash
npm install @anthropic-ai/sdk @modelcontextprotocol/sdk
```